**I opened a skill folder for Claude Cowork and found a file called SKILL.md. What goes in there, and how detailed should I be?**

SKILL.md holds the skill's instructions. A skill is a reusable playbook that teaches Claude one kind of work, and SKILL.md is the brief within it. The file needs to cover three things: what the skill does, when Claude should use it, and how to carry out the work.

For the level of detail, picture writing a runbook for a colleague who has just joined. The test is whether that person could actually do the job from what you wrote. If they would be left guessing at a step, make that step more specific.